**What do Figma and Miro actually add to a competitor audit in Claude Cowork?**

*I've run plenty of teardowns by hand. Before I connect anything, I want to know what each integration is for.*

Each connector covers a different stage of a competitive heuristic audit, which is a review that scores competitor screens against a set of usability heuristics.

Figma helps with the comparison. Once it is connected, Claude can set competitor screens side by side with your team's own current frames.

Miro helps with presenting the result. Its connector lets Claude drop the scored teardown onto a board for your competitive workshop.

You add a separate connector in Claude Cowork for each tool, and you control the permissions and access.